# Code Review: Adding a Conversation ID to a Traced Claude API Call in Python

**Context.** A service uses the Anthropic Python SDK with OpenTelemetry tracing. Its client names a specific tracer provider (the object that creates spans) and records content on spans. The change under review tags one call with a conversation ID.

**Submitted code**

```python
client = Anthropic(
    open_telemetry={"tracer_provider": provider, "traces": {"content_mode": "content"}}
)

message = client.with_options(
    open_telemetry={"conversation_id": "conv_42"}
).messages.create(
    model="claude-opus-5-6",
    max_tokens=1024,
    messages=[{"role": "user", "content": "Hello, Claude"}],
)
```

**Comment 1, constructor: approved.** The dict has the right shape. `tracer_provider` is a top-level key of `open_telemetry`, and `content_mode` sits one level down, under `traces`.

**Comment 2, approach: approved.** Chaining `with_options(...)` into `.messages.create(...)` is the way to set `conversation_id` for a single call. The method hands back a copy of the client, and the request goes through that copy.

**Comment 3, option value: change required.** `with_options` overwrites `open_telemetry` as a whole. The copy in the submitted code gets a dict containing `conversation_id` and nothing else, so the chosen provider and the `"content"` mode set in the constructor are not carried into this call. Begin the new dict from the client's existing settings with `**client.open_telemetry`, then add the key.

**Revised code**

```python
message = client.with_options(
    open_telemetry={**client.open_telemetry, "conversation_id": "conv_42"}
).messages.create(
    model="claude-opus-5-6",
    max_tokens=1024,
    messages=[{"role": "user", "content": "Hello, Claude"}],
)
```

After the revision, the call runs with all three settings: the `provider` object, content recording, and the conversation ID `conv_42`.